Omitting `aws_region=` remains valid for `AnthropicBedrock()` and `AsyncAnthropicBedrock()` on the `anthropic` Python SDK 1.x, on one condition: the deployment has to supply a region. Evidence for that can be found in env files, Dockerfiles, deployment manifests or AWS profile config. Where a region is demonstrably provided, the call needs no edit.

```python
client = AnthropicBedrock()  # fine on 1.x when the deployment sets AWS_REGION
```